Picture a Claude Managed Agents (beta) session with 10 subagent threads working on delegated tasks and 15 more sitting idle. That session has reached its ceiling, because idle threads are counted alongside active ones. Any threads belonging to a workflow run, the background execution of an agent-written program, add nothing to the total, and neither do the threads of an advisor model. The ceiling is the cap of 25 child threads at a time per session.